**Q: I've been setting every Seedance 2.0 segment to 15 seconds out of habit. I suspect picking exact lengths would actually save noticeable credit on QuickDesign. True?**

Yes, and the QuickDesign skill (quickdesign plugin, anthropics/claude-plugins-community) makes that argument with numbers. It puts Seedance 2.0 at about 40 credits per second for 1080p reference-to-video, scaling linearly, so unneeded seconds are paid for. Choosing 11 seconds instead of rounding to 15 saves 160 credits on a segment, since 11s costs 440 credits and 15s costs 600. For a 3-segment ad whose segments average 12 seconds instead of 15, the skill puts the saving at about 360 credits per video. It calls this tight duration picking: using the shortest length that fits the segment's script.